A platform engineer asks her teammates to paste the whole error whenever Claude Code reports `API returned an empty or malformed response`, because the first line alone doesn't show who answered. From v2.1.234, the rest carries the evidence; before that, the message ended after `intercepting the request`.

A `Response:` clause gives the content type, the kind of body (such as `body is an HTML page` or `empty body`), its size in bytes, and whether an Anthropic request id was present. It also lists a recognizable server such as `nginx` or `cloudflare`, and intermediary headers such as `cf-ray` or `via`, when present.

A further sentence names the failed streaming request's id and the failure that triggered the non-streaming retry. If a stream had opened, it reports how many events arrived and, if any did, how long the stream had been silent.